A plugin author who lists a plugin in Anthropic's directory, the catalog of plugins and connectors on claude.ai and in Cowork, also reaches Claude Code users. When someone installs the listed plugin from the directory on claude.ai, it becomes part of their account. Their Claude Code sessions then load it through account sync, using the plugin's name followed by the suffix `@synced`, in the form `<name>@synced`.